Someone who is not a lawyer receives two things together: the element chart and a one-page brief to take to an attorney. The brief lists the claim or patent, side, jurisdiction, phase, elements, counts of supported, gap and needs-discovery items, and the three most load-bearing open questions. An accompanying warning calls the chart a research draft, requires review by an attorney in the relevant jurisdiction first, and cites Rule 11 and substantive legal consequences for serving contentions, filing a brief or basing a merits opinion on it. Anthropic's `/claim-chart` skill (litigation-legal plugin, claude-for-legal repository) triggers this when the role is Non-lawyer.